`anthropic_rbac_roles` is a data source in the Anthropic Terraform provider, which is in public beta and is installed from the source address `anthropics/anthropic`. It returns a list of RBAC (role-based access control) Roles through a read-only attribute called `items`. Because the provider is beta pre-release software, later development may bring breaking changes that require configuration updates.

```hcl
data "anthropic_rbac_roles" "all" {}

output "roles" {
  value = data.anthropic_rbac_roles.all.items
}
```